**Post-incident review: approvals that never reached the reviewer**

*What happened.* A team ran an agent on Claude Managed Agents (beta) in sessions with async tools. One tool call needed approval, yet it stayed unanswered while the agent kept working on other things.

*Cause.* The approval handler looked for pending calls only after a `session.status_idle` event. With async tools, other work can continue while a call awaits confirmation, and the idle event might never be emitted.

*Fix.* The handler now reacts to the tool-use event itself. When that event arrives with `evaluated_permission` (the permission check's outcome) set to `"ask"`, its ID goes to a reviewer, and the decision is sent with the Python SDK:

```python
def answer(session_id, event_id, approved, reason):
    confirmation = {
        "type": "user.tool_confirmation",
        "tool_use_id": event_id,
        "result": "allow" if approved else "deny",
    }
    if not approved:
        confirmation["deny_message"] = reason
    client.beta.sessions.events.send(session_id, events=[confirmation])
```

A typical `reason` is "Do not create issues in the production project. Use the staging project." The denied tool does not run, and the agent reads that text in the tool result that reports the rejection. An approved tool runs; if it is a custom tool, the team's application executes it and sends the result.

*Follow-ups.* Reviewers were told that in async sessions a call they allow can start while an earlier call is still waiting. The team also subscribed to webhooks, which notify an application when a session pauses for input, and kept the tool-use event as the trigger for collecting approvals.